Olga coaches a rowing club and writes Java in the evenings. She'd like a little program that drafts training-week summaries, but her Gradle build script is blank and she doesn't know how much belongs in it.

For the Anthropic Java SDK, the Claude API quickstart's `build.gradle.kts` consists of five blocks:

```kotlin
plugins {
    application
}

repositories {
    mavenCentral()
}

java {
    toolchain {
        languageVersion = JavaLanguageVersion.of(25)
    }
}

dependencies {
    implementation("com.anthropic:anthropic-java:3.27.0")
}

application {
    mainClass = "QuickStart"
}
```

From the top, they apply the `application` plugin, name Maven Central as the repository, set the toolchain's language version to 25, add the SDK at version 3.27.0, and make `QuickStart` the main class. That name matches `QuickStart.java` in `src/main/java/`. Olga needs JDK 25 or later and Gradle on her `PATH`, and she launches the program with `gradle run`.